**HIPAA and GDPR compared in the clinical-trial-protocol skill**

Section 10.3 of a protocol drafted with clinical-trial-protocol, a skill in Anthropic's anthropics/healthcare repository, treats two privacy regimes. The skill's output is not legal or regulatory advice.

| | HIPAA | General Data Protection Regulation (GDPR) |
|---|---|---|
| Condition | US study | EU participants or sites |
| Document | HIPAA Authorization signed by participants | Data Processing Agreement between sponsor and sites |
| Participant rights named | Right to revoke | Access, rectification, erasure, data portability, restriction of processing |
| Time limit | Expiration, or a statement that there is none | Specified retention period |
| Authority told of a breach | Office for Civil Rights (OCR) | Supervisory authority |

On the US side, the authorization covers use of Protected Health Information (PHI) for research and three kinds of disclosure: to the sponsor, to regulatory authorities and for safety reporting. It also specifies the types of PHI, who may use or disclose it, and the purpose.

On the EU side, the legal basis for processing is participant consent together with legal obligations, meaning regulatory requirements. The retention guidance cites ICH-GCP: a minimum of 2 years after last approval, or longer per regulations. A Data Protection Officer is appointed if required.

Apart from the authority notified, the response to a confidentiality breach is the same under both regimes. The breach is reported to the sponsor, the institutional review board (IRB) and participants (if identifiable), and mitigation measures are implemented.